All of Virginia's state agencies were required to use "agentic AI regulatory review" after the governor saw what one startup's regulatory analysis had done. As Anthropic recounted on November 17, 2025, he loved the work of Vulcan Technologies, a Y Combinator company that builds with Claude Code, so much that he put the mandate into an order. That order is Executive Order 51.